All the usage numbers that a warehouse-scheduling assistant's developer has come from production settings, at a higher effort level than she plans to test. She multiplies them by newer Claude models' token prices to see which deserve a trial.

Those estimates will run high. The cost-plausibility screen in a Claude API cost search projects each tier's low-effort cell, and a billing texture (token usage profile) from a different effort overstates a low cell by roughly the effort ratio. At the screen, that error pushes toward silent exclusion: a viable tier is dropped and nothing flags it.

The better input is usually on hand, because the round-0 diagnostic runs one or two cheap cells on the old model at another effort and so buys a low-effort texture. If only the baseline's own-effort texture exists, she discounts it by the measured round-0 effort ratio before applying the bar.